**Cache breakpoints when resending a whole thread**

*I mark the newest message block with `cache_control` on every turn of my message thread and keep a local history. If I have to resend everything, can I post that history unchanged?*

Clean it up first. With Claude API message threads (beta header `message-threads-2026-08-12`), resending the full conversation in a new create request is called a replay. A request with `thread` allows at most 4 breakpoints. During normal continue requests, breakpoints on stored messages aren't counted, which is why marking each turn works. In a replay, all those messages are in the request again, and their markers can push it over the limit.

Strip `cache_control` from the earlier messages and leave a single breakpoint on the last block. That keeps the replay inside the limit of 4.